**Briefing: validation and scale in clinical-note-extract**

**Subject.** The clinical-note-extract skill is part of Anthropic's Claude for Healthcare plugin, which is experimental and not validated for clinical use. Its README calls it the extraction primitive under care-gap detection, adverse-event surveillance, trial-eligibility screening, prior-auth evidence assembly and registry abstraction.

**Division of labor.** Reading and checking are separate jobs. A worker, which handles one note, hands back only what it read: `value`, `span`, the three assertion axes (`presence`, `temporality`, `experiencer`), `unit` and `null_reason`. The calling session then performs a validation pass. It runs the `check` attached to each field, for example a terminology lookup, a range, a date or a pattern, and attaches the results.

**Dependencies.** The skill needs connectors for whichever code systems the schema (the list of variables to extract) names. Examples are ICD-10, HCPCS, NPI Registry, and a terminology server for SNOMED/RxNorm/LOINC. A missing connector does not block extraction. Its fields remain `unvalidated`, and the completion report lists the systems that had no connector.

**Cost.** Each distinct code costs one connector call, however many times it occurs.

**Capacity.** The workflow path handles at most a few dozen notes per call, because the note text travels inline in the workflow's `args`. Larger corpora go through a runner:

```
bun <skill-dir>/scripts/batch.ts <notes-dir> <schema.json> [out.jsonl]
```

Environment variables such as `NE_CONCURRENCY=12` and `NE_MODEL=sonnet` configure it. The `batch.ts` runner reads files in trusted code that no model steers and spawns a tool-disabled process for each note. Its security posture matches that of the workflow's no-tools worker, without the ceiling set by the orchestrator's context.